"I turned on code execution, so why did this chat still run out of room?" asks a graduate student who pasted a huge pile of interview transcripts into her very first message to Claude. She expected automatic context management to cope. That feature, which requires code execution, summarizes earlier messages when a conversation approaches the context window limit, the amount of information Claude can work with in one chat. It is not a guarantee against every limit: rare edge cases may still encounter context limits, and a very large first message is one of them. For this much material she can start a new conversation or use a Claude project. Projects use retrieval-augmented generation (RAG), which loads only relevant content into the context window.